**Go developer, Claude Managed Agents beta. My loop over a session's past events waits for a nil cursor. What marks the last page?**

In Go the end marker is an empty string: stop when `NextPage` is `""`. Until then, pass each response's `NextPage` as `Page` on the following request. You need every page to rebuild the state of workflow runs (executions of agent-written multi-agent programs) from events.

The rule is the same everywhere: send `next_page` back as `page` until `next_page` is `null` or missing. Only the spellings change:

| Language | Cursor field | End value |
| --- | --- | --- |
| Go | `NextPage` | `""` |
| Python, Rust | `next_page` | `None` |
| Ruby | `next_page_` | `nil` |
| Java | `nextPage` | `Optional.empty()` |
| PHP | `nextPage` | `null` |
| C# | `NextPage` | `null` |

C# also names the request parameter `Page`, and the CLI takes `--page`.